**Q: For my own retry after a Claude refusal, I'm holding a credit token and don't want to spoil it. Which edits to `speed` are safe?**

A: Removal is safe and addition isn't. If the refused Claude API request used fast mode, delete `speed` from the retry: the fallback model then runs at standard speed, and the credit token stays valid. Going the other way has a cost. Adding `speed` to the retry doesn't keep the credit token valid, so avoid upgrading a standard-speed request to fast mode on the second try if you want to use the token. This applies to retry code that you write yourself, as opposed to server-side fallback or the SDK's middleware.